A cloud or gateway administrator configuring a system to trust Claude's tokens needs to know who issues them, where the signing keys are located, and what the organization's token subjects begin with. None of these has to be typed by hand. The issuer, the signing-key location, and the **Subject prefix** appear with copy buttons in the console for Claude Tag's Federated agent access.